**Q: My Claude Managed Agents agent has no geography set. How do I send one session's model requests to US inference from Python? Can I pass just the geo?**

Pass the model `id` along with it. In Claude Managed Agents (beta), you pin a session by putting `inference_geo` in the `model` field of an `agent_with_overrides` object, the per-session override form. That override replaces the agent's `model` in full, so the `id` has to be restated. With `claude-opus-5-6` in the Python SDK:

```python
session = client.beta.sessions.create(
    agent={
        "type": "agent_with_overrides",
        "id": agent.id,
        "model": {"id": "claude-opus-5-6", "inference_geo": "us"},
    },
    environment_id=environment.id,
)
print(f"Inference geo: {session.agent.model.inference_geo}")
```

The response echoes the pin in `session.agent.model.inference_geo`. At creation, the value is checked against your workspace's `allowed_inference_geos`.